**Replacing a wait-then-print call with live text in Python**

A program that calls `messages.create` in the Anthropic Python SDK and then prints the message shows nothing until the reply is done. Showing Claude's words as they arrive takes three steps: create the client, open a stream in a `with` block, and print every piece in a loop. The method that opens the stream is `client.messages.stream`, and the loop runs over `stream.text_stream`.

```python
import anthropic

client = anthropic.Anthropic()

with client.messages.stream(
    max_tokens=1024,
    messages=[{"role": "user", "content": "Describe how tides work."}],
    model="claude-opus-5-6",
) as stream:
    for text in stream.text_stream:
        print(text, end="", flush=True)
```